Ramp chooses where to apply agents by continuing to look for cases with a bounded downside, CTO Rahul Sengottuvelu said on Office Hours with Boris Cherny. These are problems where Ramp knows for sure that the effects of a bug in the code would be extremely constrained and where there is an upside. He said the company was expecting a massive increase in productivity, especially with the next few models, and was therefore readying its verification loops, CI and CD in particular.